Architects chatting with a building-design assistant can ask it for a daylight simulation, a tool call that takes a long while to finish. During the wait they want to keep asking about door widths and materials. The developer's stopgap is a second chat window backed by a separate session.

Async tools in Claude Managed Agents (beta) make the second window unnecessary. With them, the agent keeps working and answers messages while slow tool calls are still running, so the door-width question gets a reply in the same conversation.

The setting is `async_tools`, supplied when the session is created with `POST /v1/sessions`. A session is one run of a stored agent, and it streams events to the client. The client's duty under async tools is to answer each call as its event arrives on that stream.